A parking-garage finder labels everything it sends, so tool output goes back to Claude under a short heading. Each such request returns a 400 error:

```json
"content": [
  { "type": "text", "text": "Here are the results:" },
  { "type": "tool_result", "tool_use_id": "toolu_01" }
]
```

The Claude API requires `tool_result` blocks to lead the `content` array of a `user` message. Text may only follow them:

```json
"content": [
  { "type": "tool_result", "tool_use_id": "toolu_01" },
  { "type": "text", "text": "What should I do next?" }
]
```

The second form is valid when the assistant turn called only client tools, which the application runs itself. If that turn also called a server tool, one that Claude runs internally, and it has no result block yet, the message must contain `tool_result` blocks alone.